**Token budget is tight on our project. What do the extra files in an Agent Skill actually cost us: the reference docs, the data, the scripts?**

Nothing until they're used, and the two kinds are counted differently. Reference files, data, and documentation bundled in the Skill's directory consume no context tokens until Claude actually reads them, however large they are. A utility script can be run through bash without its full contents being loaded, so only the script's output consumes tokens.

Because of this, the recommended practice is to bundle comprehensive resources: complete API docs, extensive examples, and large datasets. The place to be concise is `SKILL.md`, the main instruction file, since once Claude loads it every token competes with conversation history and other context.